A backend developer named Tomas has started sketching a loop that repeatedly asks Anthropic's servers whether there is anything for his own sandbox machines to run. He expects to spend days on it before his first session executes.

That loop already exists. The SDKs and the CLI ship a pre-built environment worker, and it calls the Claude API's environment work endpoints automatically in order to orchestrate sessions with self-hosted sandbox environments. Among those endpoints is the beta Poll for Work call, `GET /v1/environments/{environment_id}/work/poll`, which long polls the queue for work items.

Developers are not required to invoke these endpoints directly, and their descriptions are published for reference only. Tomas can run the provided worker and drop his hand-written polling code.